**Q: Python SDK, Claude Fable 5.1, system messages with `clear_at`. What does the call look like?**

It goes through the beta client. Entries with `role: "system"` and `clear_at: "next_user_message"` are turn-scoped system messages, which the API clears once a later user message exists. They are a beta feature, so you call `client.beta.messages.create` and pass the beta name in `betas`:

```python
import anthropic

client = anthropic.Anthropic()

response = client.beta.messages.create(
    model="claude-fable-5-1",
    max_tokens=16000,
    betas=["mid-conversation-system-clear-at-2026-08-21"],
    tools=tools,
    messages=messages,
)
```

In this call, `tools` is your list of tool definitions and `messages` is the conversation history. The turn-scoped entries live inside `messages`, for example right after a user message that carries tool results.